On his first day with the anthropic-sdk-typescript codebase, Dmitri needs to know which files people write, which ones a code generator produces, and where the release number is recorded.

The repository's CLAUDE.md lays out the map. The directories `src/lib/` and `examples/` are hand-written, and the generator never touches them. The generator's own files are not purely machine output, because they have custom code mixed in. That group includes `src/client.ts` and files under `src/core/`, `src/internal/`, and `src/resources/`, so Dmitri may meet hand-written lines inside a generated file. The SDK's version is not kept in one place. It lives in three files:

```
package.json
src/version.ts
.version-manifest.json
```